**When another paragraph of instructions is not the best fix**

After reading failing eval transcripts from a Claude app, the next edit need not be more written guidance. Sometimes the model is steered more effectively by seeing a worked example, being given a code snippet, or having a helper script available. In those cases the `/claude-api hillclimb` loop proposes that concrete artifact as the round's change. The form of a proposed change is a free choice, prose or otherwise, provided the user raises no objection.